A teacher who runs a piano studio from her home hands out practice sheets in a folder with her studio's name on the cover. Before she starts printing exercises made with a new tool, she wants to know whether anyone else's name will appear on the sheets that families take home.

With the Sight Reading plugin for Claude, another name does appear. The PDFs and pages carry a SightTune credit and a mention of SightTune's iPad app. The plugin's `piano-exercises` skill makes a PDF to print and a page that plays the exercises aloud, so she can expect the credit and the app mention both on paper and on the playback page. The plugin's listing in the Claude marketplace states this in its description, which means she can weigh it before selecting "Add to Claude".